# Case study: choosing genes for a primary cilia screen

Primary cilia are antenna-like structures on cells. A university lab, described in Claude Academy's AI Fluency for Scientists (beta) course, had to decide which genes to test in a screen for them. A single focused screen can cost upwards of $20,000, so labs can test only a limited list.

## The usual method

Researchers normally read through the literature and add candidate genes to a spreadsheet one at a time. Written as instructions for Claude, this becomes a steps-style prompt, which spells out the procedure to follow:

```
Search for recent review papers on primary cilia formation in human cells. List the genes they mention. Rank the genes by how many papers mention them. Give me the top 15 in a table, with a one-line reason and a citation for each.
```

## What the lab tried

The lab gave Claude the target and asked what should be studied. Its setup went further than a chat, because Claude worked from a map of how molecules relate to each other.

## Status of the result

When Anthropic wrote up the work, the lab was still testing whether Claude's picks beat the spreadsheet. The case therefore illustrates an approach and does not establish that it won. The lab is featured through Anthropic's AI for Science program, which gives researchers free API credits.

## When the approach applies

Handing Claude an outcome suits a task where you can state what success looks like and would accept a better method than your own. Steps remain the right choice when the method matters, as with a protocol that must be identical each time. The course presents neither style as always better.